After asking the analyst for a cleaned-up spreadsheet, Amara, an operations coordinator, sees her uploaded file listed in the chat but nothing to click to fetch the new one. The app is the assistant-ui Managed Agents quickstart from anthropics/claude-quickstarts.

Deliverables that the analyst writes to `/mnt/session/outputs/` are meant to come back as download chips through this call:

```
files.list({ scope_id })
```

The `scope_id` query parameter is newer than the rest of the API, and the quickstart's README says it is not enabled on every organization yet. Where it isn't, the call returns `400 unknown field scope_id`. The file `lib/managed-agents/session-files.ts` catches that error, leaving upload chips without download chips. The route and its membership check are written to the documented shape, so the download chips will appear once the parameter reaches Amara's organization.